**`policy_attestations` when creating an EFS user profile**

`policy_attestations` is the argument through which a platform on Amazon Bedrock attests that an end customer is on the Enterprise Frontier Safeguards (EFS) eligibility list. It maps the policy `efs_edc_20261119` to an object with `type` set to `list` and the `elst_` list ID. The Anthropic Python SDK call also takes `name` and a beta value:

```python
profile = client.beta.user_profiles.create(
    name="Example Co",
    policy_attestations={
        "efs_edc_20261119": {
            "type": "list",
            "eligibility_list_id": "elst_011CZkZEw1jJdr7oATSiWoB2",
        },
    },
    betas=["platform-efs-attestation-2026-11-05"],
)
```

Onboarding pauses here until Anthropic approves the profile.